**Why the Claude Code version matters on January 20, 2027**

A team that runs Claude Code on Claude Platform on AWS, or on Claude Models on Google Cloud (Anthropic managed), should check its version before January 20, 2027 UTC. With v2.1.353 or later, Claude's consultations of a second, typically stronger model are switched off on that date. With an older version, ending those consultations is up to the user, who must disable the feature manually. The feature in question is the advisor tool, which is deprecated.